Picking a single field as the refusal flag for an agent session on Claude Platform goes wrong whichever field is picked. With the stop reason alone, a turn that a safety classifier declined slips through when it reports `"end_turn"`. With the details alone, a declined turn slips through when they are `null`. Both cases can occur in Managed Agents, which supports refusals in beta on the Claude API and Claude Platform on AWS. The fields in question are `stop_details.type` and `stop_reason.type` on `session.status_idle`, and `"refusal"` in either one marks the turn.